The initiating-coverage skill's Task 5 reference, in Anthropic's anthropics/financial-services repository, gives Claude two verification duties for the initiation report. All citations must be clickable hyperlinks instead of plain-text URLs, and multiple links are to be tested to confirm that they work. All figures must be verified against the Excel financial model and match it exactly. On skipping verification, the reference states: "Quality check is NOT optional".